**Q: Hand-rolled refusal retry on the Claude API. After model B answers the refused turn, does the next user message go back to model A?**

In the pattern Anthropic documents for doing the retry yourself, it goes to model B. That pattern has three parts: your application detects that the first model refused the request, it sends the request to a second model, and it keeps the conversation on that second model afterward.

The switch therefore lasts beyond the one refused turn. If model A declined turn five and model B answered it, turn six is addressed to model B as well. Anthropic's example "Retrying a refused request on another model" walks through all three steps.